**Briefing: when the Zoom plugin tells Claude to switch to zoom-rest-api**

The Zoom plugin in Anthropic's knowledge-work-plugins repository (`partner-built/zoom-plugin`) contains a zoom-mcp skill for Zoom MCP, Zoom's Model Context Protocol tools, and a separate REST API skill at `rest-api/SKILL.md`, known as zoom-rest-api. The zoom-mcp skill instructs Claude to route to the REST API skill whenever a user needs meeting lifecycle management. Its reason is that Zoom MCP currently lacks deterministic CRUD tools for meetings: it has none to create, update, list or delete them. Its meeting-lifecycle example illustrates two ways a conversation reaches REST.

*Directly, from the request itself.* The skill lists four sample prompts that should route to REST. One asks for a 45-minute design review to be created for next Tuesday. A second wants a Q1 planning meeting moved to Friday at 3pm Pacific, and a third asks for the team sync scheduled for March 10th to be deleted. The fourth reads "Show me all my scheduled meetings for this week."

*Partway through, after two MCP calls.* The skill's three-step hybrid example opens with `search_meetings`, given a query and a date range in YYYY-MM-DD form:

```text
1. search_meetings
   q: "client onboarding"
   from: "2026-03-01"
   to: "2026-03-06"
```

Next comes `get_meeting_assets`, whose `meetingId` holds either a meeting ID or a UUID:

```text
2. get_meeting_assets
   meetingId: "MEETING_ID_OR_UUID"
```

The third step depends on the user. Should they then want to reschedule or delete the meeting, Claude is to route to zoom-rest-api and perform the CRUD operation there.